A hobbyist novelist has been chatting with Claude about one manuscript for hours, pasting in chapters along the way. A detail she established partway through, that a character is left-handed, was missed in a later scene, and her instinct is to paste in still more chapters.

Large language models tend to lose information from the middle of their context, much as people forget the middle words of a memorized list. It happens inside long conversations, pasted documents, and context windows filled to the brim, a context window being the span of text the model works from. Her situation combines a long conversation with pasted documents. The fix is to structure context more smartly rather than add more of it: include only the passages the new scene depends on, and restate must-follow details near the end, where they are out of the weakly weighted middle.